**Raw HTTP client, plugin shares. Stop paging when `data` is empty?**

No. Stop when `next_page` is `null`. In the Plugins API for Claude Enterprise, `GET /v1/organizations/plugins/{plugin_id}/shares` returns `plugin_share` objects in a `data` array with a `next_page` field beside it. A page can arrive empty while `next_page` still has a value, and in that case you have not seen the whole list. Quitting on the first empty array could make a shared plugin look unshared.

If switching to the Anthropic Python SDK is an option, iterating over the list result requests the remaining pages for you:

```python
client = anthropic.Anthropic()

shares = client.organization.plugins.shares.list("plugin_01Mr2wP7sU3aJ8vX5cY6nS9t")

for share in shares:
    print(f"plugin_id: {share.plugin_id}")
```

Either approach needs the `read:plugins` scope.